Zero data retention (ZDR) eligibility of end customers can be checked in code, and Claude Code can write that code. A few conditions come first: Claude Code must be on its latest version, telemetry must not be off, and Claude Code must not be running through a Claude apps gateway or a cloud platform. With those met, the `claude-api` skill's subcommand to type is `/claude-api customer-zdr-eligibility`.